Configured checks in the Anthropic SDK browser and computer toolsets (beta, Python and TypeScript) sit between Claude's calls and your driver, the component that operates the browser or desktop. Two examples are a URL policy for the `navigate` call and an approval callback. You choose which checks to configure, the SDK runs them, and only a call that passes is sent on to the driver.